A tutoring app manages conversation history in its own backend and wants to keep shrinking long sessions there. It calls a Claude model that runs the preserved-thinking check, under which rewriting earlier turns in client code invalidates every later thinking block.

Two client-side reductions remain valid on the Claude API for such models. The first is a compaction that replays nothing earlier: the backend replaces the history with one summary message and continues from it. The second is a prune, such as collapsing bulky tool results to one-line extracts, after which the client drops every thinking block that comes later than the pruned content. That route costs the reasoning those blocks held.

The tutoring team can summarize a finished lesson into a single message, or prune and accept the lost reasoning. Pruning while still sending the later thinking blocks is the invalid combination.